# Troubleshooting 404 and 400 responses from List Plugin Shares

**Endpoint:** `GET /v1/organizations/plugins/{plugin_id}/shares` in the Claude Plugins API, which lists the shares of a member-owned Plugin.

## First check: does the organization have the API?

The Plugins API exists for Claude Enterprise organizations only. A Claude Platform (Claude Console) organization cannot use it, and an organization with HIPAA readiness enabled cannot either.

## The call returns 404

*The Plugin is organization-owned.* Shares belong to member-owned Plugins. A Plugin that the organization owns has installation settings in their place, and this path answers 404 for it.

*The key may not read the organization named in `organization_id`.* Reading a different organization is limited to a `read:org_audit` or `read:compliance_org_data` key that was created for all of a parent organization's linked organizations. Any other key may put only its own organization's ID in that query parameter, and a different organization gives 404.

*The named organization is out of reach even for a parent-wide key.* A 404 also results when `organization_id` names an organization that is not a child of the key's parent, or a child where the Plugins API is not available.

## The call returns 400

Look at the format of `organization_id`. The value must be the organization's UUID or its ID with the `org_` prefix, and anything that is neither returns 400.

## The request has no `organization_id`

The parameter is optional for most keys, which read the organization they were created in. A key that has no organization of its own must pass `organization_id` on every request.